After rolling its database back two days, a 3D-printing service has refrozen its agents and wonders whether the job is done. Yesterday's finished slicing reports exist only in the sessions' working folders.

Pausing is one item among several on a restored self-hosted Claude Managed Agents server. The administrator also:

- repeats each forced stop made since the backup,
- redoes other later changes, such as revoking keys,
- archives every session that ended after the backup,
- deletes again every session that had been deleted.

The reports have a deadline. Sessions that were just archived lose their `/workspace` files after sandboxes start, and so do sessions newer than the backup. The team copies `/workspace` out of both groups while sandboxes are still stopped.